Searching the Anthropic C# SDK's assembly for `stop_reason` or `output_tokens` will not surface those snake_case names. They are Claude API wire-format fields, and the DLL stores them in a different way from class and property names. What a quick search can locate is the C# side, such as the name of a class or property. The command for that is `strings ~/.nuget/packages/anthropic/*/lib/*/Anthropic.dll | grep -i <term>`, with the search word in place of `<term>`.